A Claude Enterprise security server may first see certain claude.ai tool calls in the conversation's next `prompt` event, if one follows, after they ran; the conversation retains them with their results. Examples are tools for reading the user's saved memory and past chats, supplying local time, ending the chat, moving to a larger model, finding other tools, proposing research or web search, and listing, searching for or suggesting skills, plugins or connectors. Turning on **Validate tool calls** doesn't guarantee a check beforehand, because such built-in tools might be omitted from the Inference hooks `tool_call` event.